**Settling ERP questions once instead of guessing on every run**

If a plant's ERP setup were never written down, the skills of the Claude for Manufacturing plugin would guess at it each time they ran. To avoid that, the plugin collects the answers during setup and stores all of them in one place, the `### ERP scope` part of the `## Plant context` block (`config-profile.md`). The questions come from `erp-scope.md`, which the `onboarding` skill reads in Step 1, after the ERP connection is live or the plant has supplied its exports. The plugin is published in Anthropic's claude-plugins-official repository on GitHub.